# Briefing: how far a Claude Tag Bundle's network rules reach

**Subject.** The beta Claude Tag organization API lets an organization place host rules, called Bundle Domains, on a Bundle, and attach that Bundle to Slack. Where a rule takes effect depends on both.

**Attachment decides where a Bundle is usable.** Attach Bundle (`POST /v1/organizations/claude_tag/bundles/{bundle_id}/targets`) connects a Bundle to either a Slack channel or a Slack workspace. A workspace attachment is the broad option: the Bundle can then be used in the workspace itself and in each of its channels.

**Rules follow the sessions.** Create Bundle Domain (`POST /v1/organizations/claude_tag/bundles/{bundle_id}/domains`) allows or blocks requests in the sessions that can use the Bundle. Some traffic is exempt in an Anthropic-hosted environment: Claude's fetch tool, along with API requests and Git operations on GitHub, is outside what the Bundle Domain controls there.

**A block can lose.** Blocking a host in one Bundle does not guarantee that the host stays blocked, because a Bundle attached closer to the channel can override the block.

**Seeing the attachments.** List Bundle Targets (`GET /v1/organizations/claude_tag/bundles/{bundle_id}/targets`) returns the Slack channels and workspaces a Bundle is attached to, sorted by `created_at` with the newest first. Each entry is a Bundle Target. The listing is limited to channels and workspaces the organization owns; an attachment to anything else has no Bundle Target and is not shown.